**Q: Building a per-person usage dashboard for Cowork cloud sessions. Group by email or by user ID?**

Neither; group by `user.account_uuid`, the user's account UUID. The other two attributes in Cowork's OpenTelemetry events are unreliable keys for sessions that run in the cloud. `user.email` can be absent there, for example when a scheduled task runs in the cloud, so some events would have nothing to group on. `user.id` is a random value in cloud sessions and can change when a session stops and resumes, which would split one person across several rows. Note that `user.account_uuid` is an account attribute, present on first-party deployments only. Cowork monitoring is available on Team and Enterprise plans.